**Product-legal plugin: how do I step out of a matter without closing it?**

Use `/product-legal:matter-workspace none`. This subcommand of the matter-workspace skill, part of the product-legal plugin in Anthropic's claude-for-legal repository, detaches you from any active matter so that you work at practice level only. The skill tells Claude to set the `Active matter:` line in the practice-level CLAUDE.md to `none — practice-level context only` and to confirm with you. The practice-level CLAUDE.md is the plugin's practice profile, stored at `~/.claude/plugins/config/claude-for-legal/product-legal/CLAUDE.md`, and its `Active matter:` line is the single record of which matter is active.